Claude's inline visuals are custom visuals that Claude builds as part of a chat response when a picture is the clearer answer to the question. One might be a diagram to click into while Claude explains, a chart to filter while asking follow-ups, or something that plays when the concept is a sound. The visual streams in alongside the text, and the conversation keeps going afterward. The feature is in beta on all plans, on claude.ai on the web and in the desktop apps, but not yet on mobile.